**Following an agent across Claude Code plugin hook events**

A plugin author who wants to recognize the same agent from one hook event to the next got one agent id across plugin hook events on October 3, 2026, in Claude Code 2.1.289. To see whether an agent is idle or waiting, that version added those two states to `$.agent.list()`. For teammates, the addition in the same release was `agent.spawn`.